Adding an App Engine service next to an existing Compute Engine (GCE) instance does not call for a second issuer in Claude Platform's Workload Identity Federation. Both receive tokens from Google's common issuer, as do Cloud Run, Cloud Functions and GKE with Workload Identity; federation rules are what tell them apart. Google's OIDC discovery document is public, which makes discovery mode the correct choice for `jwks`. The shared issuer is registered like this:

```json
{ "name": "gcp", "issuer_url": "https://accounts.google.com", "jwks": { "type": "discovery" } }
```